`unread-ceiling` and `direct-call` are two rules of Claude Code's `hipaa-default` mod, its plugin for organizations under HIPAA, and both hook `tool.check`. `unread-ceiling` acts where `isCeilingUnread` is set: when a call could not be matched against the deny rules in managed settings, it refuses the same callers as the `blocked-tool` rule, namely a person's mod, a built-in mod and a settings `mcp_tool` hook not known as the organization's. `direct-call` acts where `op` is set, and refuses the file or process call of a person's mod by those two rules.